**New to the Zoom Video SDK on Windows. How does my code find out that it joined, left, hit an error or needs a password?**

Through the session lifecycle callbacks of `IZoomVideoSDKDelegate`, the event interface your class implements, as listed in the Zoom plugin's Windows delegate reference. `onSessionJoin()` runs after a successful join. Leaving has two overloads of `onSessionLeave`, one with no argument and one that gives a reason. SDK errors arrive in `onError` with an error code and a detail code. `onSessionNeedPassword` fires when the session requires a password and `onSessionPasswordWrong` when the password is incorrect; both receive an `IZoomVideoSDKPasswordHandler*`.

```cpp
void onSessionJoin() override {}
void onSessionLeave() override {}
void onSessionLeave(ZoomVideoSDKSessionLeaveReason reason) override {}
void onError(ZoomVideoSDKErrors errorCode, int detailErrorCode) override {}
void onSessionNeedPassword(IZoomVideoSDKPasswordHandler* handler) override {}
void onSessionPasswordWrong(IZoomVideoSDKPasswordHandler* handler) override {}
```